**Q: We just hired our first employee in Washington state. If I add it in the employment-legal plugin, what actually changes?**

Adding Washington is one of the worked examples in the `customize` skill of Anthropic's claude-for-legal employment plugin. When WA joins the jurisdictional footprint, which is the profile's record of where employees work, the example describes effects on four commands:

- `/wage-hour-qa` starts applying WA rules.
- `/termination-review` starts applying WA rules as well.
- `/handbook-updates` prompts for a WA supplement.
- `/hiring-review` flags non-compete attempts in WA, which the skill's example labels "unenforceable".

The skill has Claude explain downstream effects like these before you confirm the change in `/employment-legal:customize`. The plugin's README describes every output as a draft for attorney review, not a legal conclusion.